**Is there a way to connect Claude to my ChartMogul data? I saw something in the marketplace but wasn't sure what it does.**

Yes. ChartMogul has a plugin in the Claude marketplace, described there with the line "Analyze subscribers, recurring revenue, and churn." The plugin is ChartMogul's MCP server, and the listing offers an "Add to Claude" button for it. As for what it opens up, the listing states that the server gives AI assistants secure access to two things: a company's subscription analytics and its customer data. The description of that access as secure is the listing's own claim about the server.